**Does the 2026-10-21 migration touch token counting and batches, or just regular message calls?**

I'm moving our Claude API integration from `2023-06-01` to `2026-10-21`. We have three code paths: live chat, a token estimator, and a nightly batch job. Can I skip the last two?

**Answer:** No, review all three. The breaking changes for the Messages API in version `2026-10-21` cover direct calls to `POST /v1/messages`, token counting requests, and every individual request inside a Message Batch that you create with `2026-10-21`. As one example, a `document` block placed directly in an `assistant` message returns a 400 error in this version, and that rule reaches your estimator and your batch entries as well as your chat code.